**tres-data-collection-commit** is a skill in the TRES Finance plugin for Claude Code, kept in the GitHub repository anthropics/claude-plugins-community. It triggers on-chain data collection in Tres Finance, an operation the platform calls a "Commit". The skill works only on wallets that have already been onboarded to Tres. Its compatibility line states one dependency: "Requires TRES Finance MCP connected (https://ai.tres.finance/mcp)". The TRES MCP supplies the tools through which the skill checks authentication and runs its GraphQL operations.